Priya, a frontend engineer, adds a call tree to a plan for her team's email app. One row names a component in angle brackets, and everything after that row vanishes. The step that packs the page into a single file reports an error.

Her page is built with html-plan, a plugin in the anthropics/claude-plugins-community repository that presents a plan as one HTML page made of blocks. Every block's source text belongs in a `<script type="text/plain">…</script>` element, placed as the block's first child. Inside it, `<`, `>` and generics are safe. Without it, the first stray `<` cuts the block short, and pack reports an error. Her fix is to wrap the text:

```html
<doc-calls title="Scheduling">
<script type="text/plain">
~ <Composer/>              @ web/src/composer/Composer.tsx:41
+   <**SendLaterMenu**/>   @ web/src/composer/SendLaterMenu.tsx:12
</script>
</doc-calls>
```